# Decision Guide: Should a Claude Agent SDK Agent Run in Plan Mode?

**What plan mode does.** With `permission_mode="plan"` set in `ClaudeAgentOptions` (Claude Agent SDK, Python), the agent writes out a detailed plan and then halts. It executes nothing.

**Choose it when a decision needs sign-off first.** Plan mode supports a "plan → review → approve → execute" cycle. Save the plan to a file, and that file becomes the artifact that stakeholders read before they commit. Organizational restructuring and major infrastructure changes are typical high-stakes cases. A CEO who asks an agent how to reorganize 25 engineers around AI work, for example, can read the proposal before anything moves.

**Expect a pause in the work.** Since the agent stops after planning, a plan-mode run alone does not complete the underlying task. Execution is a separate step that follows approval.

**Budget for capture code.** A review cycle depends on getting hold of the plan, and a plan-mode agent does not always put it in the same place. The Claude Cookbook's chief of staff notebook, configured for `claude-opus-5-5`, identifies three possible deliveries:

| Delivery | Where the plan ends up |
|---|---|
| Direct text (the ideal case) | The message stream |
| Write tool | `~/.claude/plans/`, Claude's internal plan system |
| Write tool | A custom path |

Code that reads only one of these locations can miss a plan, so robust capture covers all three.

**Treat the plans directory as a last resort.** When other capture methods come up empty, the notebook looks in `~/.claude/plans/` and opens the newest plan file. It accepts that file only if it was created in the last 5 minutes, and it ignores anything older.